A newly hired machine learning engineer knows exactly which data feature his model needs but has no idea how the company's backend expects it to be written. Block engineers built something for this gap, as Anthropic's case study describes. Block has an internal service called Beacon, and its engineers created a system that teaches Claude to write code for it. The teaching piece is an MCP server; MCP is what Block's AI agent, codename goose, uses to connect diverse systems. This server teaches the LLMs on Databricks how to submit code to Beacon. With it, Block's machine learning engineers can create sophisticated data features without deep knowledge of Block's backend systems, since the knowledge of how to submit to Beacon is supplied to the models through the server.